**Writing a chat alert for "agent paused at its budget"**

A team running Claude Managed Agents (beta) wants one chat message whenever a session stops because of its budget, the hard spend cap set at creation. Four decisions shape the alert.

**Which event fires it?** Use `session.status_idle` with a `stop_reason` of `budget_reached`. Thread events come earlier and can mislead. Each pausing thread sends `session.thread_status_idle`, normally with `budget_reached`, but a thread whose final request crossed the cap and also completed its turn says `end_turn`. Only the session-level value reliably marks the budget pause.

**Where does the dollar figure come from?** From `session.usage`, which reports cumulative usage and list cost (spend at public list rates). It follows the thread events and always sits directly before the session's idle event, so the bot holds the latest usage event and quotes it. The `workflow_run.status_idle` events sent for open runs that were not already idle need no separate alert.

**What about async tools?** With them, the cap is also checked before every tool call, and new calls are blocked once it is reached. An idle event with `requires_action` may arrive first. After a confirmation or tool result, the status can return to `running` with no model request before `budget_reached` appears. Open work, including a call allowed at the cap, raises list cost until it ends. The bot therefore waits for `budget_reached` and treats `requires_action` as a different message.

**What should the text say?** "Session paused at its budget. It is idle, not terminated; history and sandbox are intact. Change or remove the budget to resume the paused work."